An unconfirmed bid recommendation can still be quoted in the claude-for-manufacturing plugin, but on two terms: the estimator has to say so during the run, and the resulting quote notes that it went ahead on a recommendation nobody had confirmed. Surrounding context never stands in for approval. The intake form contract sets this rule for forms whose `bid_decision_state` remains `draft`, and the skill bound by it is `quote-build`.